"Analysis is AI-generated — please confirm all outputs" is the text of a prominent yellow banner that must run along the bottom of a one-slide PowerPoint summary of recent funding rounds. A slide missing this footer counts as an incomplete report. The requirement comes from funding-digest, the Weekly Deal Flow Digest skill in the S&P Global plugin of Anthropic's anthropics/financial-services repository, which labels the AI disclaimer as mandatory.